# Decision guide: reading draining External Storage in Terraform

External Storage is a bucket in your organization's own cloud account that receives inference data from each workspace it is attached to. The public beta Anthropic Terraform provider exposes it through the `anthropic_beta_external_storage` data source. This guide covers storage whose status is `draining`, particularly after a delete.

**Was a destroy refused?** The API refuses to delete storage that is in use. The destroy fails with the API's message, and Terraform keeps the storage in its state. On `draining` storage, however, a refused delete can start a removal, so check the next question.

**Has removal begun?** Read `status.draining.removal_started`. This read-only Boolean exists only under `status.draining`, where it joins `healthy` and `last_checked_at`. The other statuses have no such attribute. It turns true once a delete has started removing the storage.

**If `removal_started` is true, can you back out?** No. A removal that has started can't be undone.

**Can you still attach that storage to a workspace?** No. Storage is normally put to use by attaching it with `inference_data_privacy` on `anthropic_beta_workspace`, but once `removal_started` is true it can't be attached.

**How does the removal finish?** Another delete completes it. In Terraform, that means another destroy.

**Does `status.draining.healthy` prove the bucket works right now?** It does not. The Boolean `healthy` reports only whether the bucket passed its latest recorded check, and it can stay `true` after the bucket stops working. Do not use it for monitoring. The identical caution holds for `healthy` under `status.active` and `status.available`.